**When a Plant Has No Scheduled Exports**

Anthropic's Claude for Manufacturing plugin builds on a folder where a plant's scheduled exports land on a predictable path and cadence. Many plants have no such exports yet. The interview guide of the plugin's `onboarding` skill calls this situation common and "not a dead end," and tells Claude to answer it with an export request specification.

The test for that document is that the plant's IT group can implement it without a follow-up call. It therefore states the exact fields with their types and units, the file format and encoding, the naming convention, the landing path, the cadence, the window that each file covers, and the handling of late or corrected records.

The guide's reasoning is that IT is far more willing to schedule a report than to issue credentials. On that view, a specification is frequently the fastest path to data in the whole build. It is also how a file that someone drags manually into the conversation becomes a scheduled one.

Maintenance data has a ready-made specification. It applies where the plant's CMMS, its maintenance system, has no live connector. Three skills then read the export in place of a CMMS connector: `breakdown-diagnosis`, `daily-production-report` and `data-consolidate`.

The file is a comma-delimited CSV in UTF-8, with a header row and quoted text fields. Its name follows the pattern `cmms_maintenance_<YYYY-MM-DD>.csv`, dated the day of export. It lands in the plant's export folder beside the files from the MES (manufacturing execution system), either nightly by 02:00 local time or on whatever cadence the MES files use.